Once a file has turned up in the Files API list for a Claude Managed Agents (beta) session, two lines of Python retrieve it. Assume `files` is the result of `client.beta.files.list()` filtered by `scope_id` with the `managed-agents-2026-04-01` header. The ID of the first entry is handed to `client.files.download()`, and the returned content is then written out as `output.txt`:

```python
content = client.files.download(files.data[0].id)
content.write_to_file("output.txt")
```